# A conversation about newly added repositories in Claude Code Review

Two Claude Ship admins were looking at the **Repositories** table in **Organization settings > Claude Ship** on claude.ai, where Code Review, Claude's review of GitHub pull requests, is managed.

"I clicked **Add** above the table, picked two repositories in **Add a repository**, and pressed **Add 2 repositories**," Tomas said. "One now reviews on pushes and the other is on Manual. I changed neither."

Ines asked whether both belonged to the same GitHub organization. They didn't.

"That explains it," she said. "A repository added from that dialog begins at **After every push**. If its GitHub organization is covered as a whole, though, it takes whatever that organization's row is set to. We set **Review runs** on that row to **Manual (@claude review)**."

Tomas wanted to know what the alternatives were. Ines said each repository's **Review runs** setting picks when its pull requests get reviewed, and the remaining option is **Once after PR creation**. She added that drafts and pull requests from forks get no automatic review under any of the three.

"When I added our very first repositories, another dialog came up," Tomas said. "Today it didn't."

"That was **Choose what Claude does on these repositories**, and it follows when they're the organization's first," Ines said. "You leave **Code review** selected and clear **Steward**, if it's selected and you can change it, unless you also want PR Steward. Its button can read **Turn on** or **Done**, and clicking either one leaves Code Review on."